Every agent on the team should read the same elapsed time and the same budget, so the Claude Cookbook multi-agent latency notebook creates just one `TeamClock(budget)` and one message `Hub` per run. Agents see that clock only in the pressure and budget arms, because `show_clock = latency_pressure or budget is not None`; a default run hides it. For monitoring, progress is printed at an interval of `PROGRESS_EVERY` seconds, and afterwards you get back the answer, total wall-clock seconds, tool-call counts per agent and the complete log. The Python function doing all of this is `run_team`.